An agent shown a count of seconds can also be told that those seconds are worth saving. In Anthropic's Claude Opus 5.5 measurements on the Claude API, that message was written into the first `user` message, not the system prompt: the task came first, then a blank line, then "Time matters here: do not spend time that can be avoided, and the earlier a correct result is obtained, the better." This line is the urgency sentence that accompanies the elapsed-time clock, the marker formatted like `[elapsed 252s]`.